Rosa, a backend developer, has a key left over from an earlier project that she created in the Claude Console. She plans to paste it into the desktop app to try her company's AWS-billed Claude workspace.

That key won't work. When Claude Desktop on 3P (Claude Desktop with a third-party inference provider) uses Claude Platform on AWS as its provider, keys issued by the Claude Console are not usable.

Rosa needs a new key from AWS. In the AWS Console she goes to **Claude Platform on AWS > API keys** and generates one there. The IAM principal behind the key must have this permission:

```
aws-external-anthropic:CallWithBearerToken
```

It also needs the permissions listed under IAM policies for Claude Platform on AWS. An API key is meant for trying the connection, since everyone would share one long-lived key and requests aren't tied to individual people.